**Q: I hit "Delete data" in Claude Duet and assumed my stored website passwords went with it. Why are they still listed?**

Claude and Claude Duet share one set of saved logins, the website credentials Claude uses to sign in for you in its browser. Selecting "Delete data" in Claude Duet doesn't remove them. What it does is turn off "Always allow," the mode in which Claude can sign in without asking, for all of your logins, so Claude asks before using them again. To delete one, go to Settings > Capabilities > Saved logins, select it, and select "Remove." Saved logins are in beta and rolling out gradually on Pro, Max, and Ultra plans in the US. In Claude Duet, they don't work in the Android and Windows apps.